# Plan review: a Claude Enterprise rollout that skips its pilot

**The draft.** An admin's rollout objective says to test Claude with the design team before other members get access. The draft reads: "Grant Claude chat, Claude Cowork and Claude Code to all groups on day one. Remove whatever turns out to be unnecessary." All groups use Custom roles, so each of these surfaces (places where members use Claude) reaches a group only through a role grant.

**Comment 1: the plan contradicts the objective.** Testing with one team first calls for "pilot, then widen." Grant the surfaces to the pilot group alone, let the lessons from it shape the broad rollout, and have other groups wait until the objective says to widen.

**Comment 2: "remove later" is the costly direction.** A later grant is a role setting that can be added at any time, so holding back costs little. Revoking takes a tool away from people mid-work, after they have built workflows on it, and the admin must manage that change with them.

**Comment 3: timing and reasons are missing.** For each group, the plan should show day-one surfaces, surfaces phased in later, and the reason for each.

**Comment 4: Claude Code needs its own list.** Every group receiving Claude Code should be listed separately, because that grant brings a boundary-configuration task for the platform lead, written in Claude Code's managed settings. The platform lead needs two things from the admin: the list of those groups and what each group's code touches.